An operations manager at a logistics firm is tired of juggling separate switches for chatting, analyzing files and running tasks. She asks IT for one control that shows staff their conversations and tasks together.

In Claude Desktop on 3P (third-party deployments), that control is the enum key `desktopHome`, labeled "Desktop home" and available since version 1.52386.0. It governs Unified Claude, a single view of chats and tasks, and takes the place of three older settings: Allow Chat, Advanced file analysis and Allow tasks.

Two values exist. `standard` turns Unified Claude on. `off` turns it off, leaving just Code, or nothing at all where Code is also off. Code itself is not decided by this key; `isClaudeCodeForDesktopEnabled` still determines whether it is available. For her staff, IT sets:

```json
{"desktopHome": "standard"}
```